The Create Skill API reference gives the complete request and response schemas for creating a custom skill, which is a directory with a `SKILL.md` file that you author and upload to a workspace for Claude Managed Agents (beta). Creation is only the first operation. Once a custom skill exists in the workspace, it can be listed, retrieved, deleted, and versioned.